Priya has inherited a C++ desktop app that embeds Zoom meetings on Windows, and she has been asked to add a mute button. She wants a repeatable order of work, since more features will follow.

The partner-built Zoom plugin in the anthropics/knowledge-work-plugins repository includes an architecture guide for the Zoom Windows Meeting SDK. It demonstrates its pattern with audio mute and unmute in three steps. First, read the feature's header file to see the listener and controller interfaces. Second, implement the event listener, the class whose methods the SDK calls when events occur. Third, use the feature: get the controller, register the listener with `SetEvent`, and call controller methods.

```cpp
IMeetingAudioController* audioCtrl = meetingService->GetMeetingAudioController();
audioCtrl->SetEvent(new AudioEventListener());
audioCtrl->MuteAudio(0, true);
```

The guide says the same pattern applies to every feature, and it repeats the three steps for chat.